# How to detect breakout room changes in a Zoom App

These steps follow the breakout room example in the Zoom plugin for Claude, a partner-built plugin in the anthropics/knowledge-work-plugins repository. The plugin's guide explains why detection is needed: once a Zoom meeting uses breakout rooms, each room has a separate meeting UUID, and the app has to cope with users moving from one room to another. It may also sync state between rooms, but that part is optional.

**1. Import and configure the Zoom Apps SDK.** Bring in `zoomSdk` from `@zoom/appssdk` and declare three capabilities, with `version` set to `'0.16'`.

```javascript
import zoomSdk from '@zoom/appssdk';

await zoomSdk.config({
  capabilities: [
    'getMeetingUUID', 'getMeetingContext',
    'onBreakoutRoomChange'
  ],
  version: '0.16'
});
```

**2. Find out which room the user is in.**

```javascript
const { meetingUUID } = await zoomSdk.getMeetingUUID();
```

**3. Subscribe to room changes.** The SDK fires `onBreakoutRoomChange` when a user moves between rooms. Pass that name and a handler to `zoomSdk.addEventListener`.

```javascript
zoomSdk.addEventListener('onBreakoutRoomChange', async (event) => {
  console.log('Room changed:', event);

  const { meetingUUID: newUUID } = await zoomSdk.getMeetingUUID();
  console.log('Now in room:', newUUID);

  await loadRoomState(newUUID);
});
```

**4. Refresh what belongs to the room.** The handler only logs the `event` argument. It learns the new room's UUID from a second call to `getMeetingUUID()`, and then hands that value to `loadRoomState`, the helper that the example calls to re-initialize room-specific state for the room the user has entered.